**How do the agents in Anthropic's on-call setup know how to investigate a particular kind of bug? Did someone write all that out by hand?**

In the Claude Tag setup of Anthropic's Continuous Integration team, an orchestrator agent and the executor subagents it spins up are guided by an investigation skill, a set of markdown instructions with more detailed reference files for each bug class. At least one such file was written by Claude. Engineer Sachin Malhotra explained on August 18, 2026 that a 617-line investigation skill for shadow divergence bugs encodes every step he takes during a typical investigation. He built it by troubleshooting with Claude turn by turn during one of the incidents, then having Claude create the file from that experience.